# Code Review: A Python Chat Helper for Claude on Amazon Bedrock

**Submitted change.** The author's helper for an AWS support bot always sends a system prompt, defaulting to blank text, and the calling code prepends "mention AWS services" and "don't mention competitors" to every user message.

```python
def chat(messages, system=""):
    response = client.converse(
        modelId=model_id,
        messages=messages,
        system=[{"text": system}]
    )
    return response["output"]["message"]["content"][0]["text"]
```

**Comment 1: blank system text.** A system prompt sent through the Bedrock `converse` call must contain at least one character, so the default of `""` is invalid. Add the parameter only when there is something to send:

```python
def chat(messages, system=None):
    params = {"modelId": model_id, "messages": messages}
    
    if system:
        params["system"] = [{"text": system}]
    
    response = client.converse(**params)
    
    return response["output"]["message"]["content"][0]["text"]
```

The `if system:` check skips both `None` and the empty string. Callers who omit the argument get Claude's default self, and callers who pass a prompt get Claude in the role it describes.

**Comment 2: rules in the user message.** Please move these out. Users will see them in the conversation, the list will keep growing and repeating itself, what it should say varies from question to question, and you would have to predict every edge case to keep it complete. Pass a role through `system` instead, for example an AWS cloud support specialist. Claude then responds as that professional would, staying focused and on-brand without a rule for each scenario.